A cooking instructor streams classes through an app his nephew built. Last week the students said they could see him but heard nothing he said. This week they hear him, but there is an echo on the call.

The nephew built the app on the Zoom Video SDK, and both symptoms appear in the audio part of the troubleshooting reference that ships with the Zoom plugin for Claude, a partner-built plugin in the anthropics/knowledge-work-plugins repository. When others can't hear the user, the possible cause is microphone permission, and the solution is to request mic permission. That one is for the nephew to handle in the app. Echo is possibly caused by speaker feedback, and the solution is to use headphones, which the instructor can try in his next class without any change to the code.